/pipeline-review is a skill included in the Sales plugin for Claude Cowork. It scores the health of a customer account using four inputs: usage, tickets, NPS and the success plan. The success plan is the document holding the goals agreed with the customer, and NPS responses supply the customer sentiment. The skill is one of the customer success skills that the plugin ships with as a starting point.